A person may take a long time to approve a paused tool call, and a custom tool (one that the client application runs itself) may be slow too. If a C# client for a Claude Managed Agents session (beta) waits on either one inside its event loop, nothing else on the stream gets read meanwhile, because the basic loop handles calls one by one. The fix is to hand that slow work to a separate task. The loop in question is the `await foreach (var e in stream.Enumerate())` over the stream opened with `client.Beta.Sessions.Events.WithRawResponse.StreamStreaming(session.ID)`.